**`thinking_mismatch_allowed` entries**

`thinking_mismatch_allowed` entries appear in Claude API responses when a request sends the preserved-thinking beta header alone, leaves the `drop_block`/`error` field unset, and runs where the check is not enforced by default. The check compares thinking blocks with the history that produced them. Logging these entries in production finds history edits without changing what the model receives. They are a lower bound on what `drop_block` would remove. The 5.6 models, Claude Fable 5.2, Claude Mythos 5.2 and, on the Claude API, Vertex and Foundry, Claude Mythos 5.1 enforce by default and return a 400.